ZDR, short for zero data retention, covers thinking titles on the Claude Messages API, with restrictions that apply to Covered Models. Thinking titles are a beta feature, enabled by the `thinking-display-titles-2026-12-01` header, that streams brief descriptions of Claude's work while it reasons. The ZDR status says nothing about HIPAA, which is tracked separately: titles are not HIPAA eligible, and a HIPAA-enabled organization gets a 400 error for sending the header.